# Claude Code v2.1.238 and Remote Control messages for host apps

Claude Code v2.1.238 is the dividing line for what a host app is told when it signs out or switches accounts during a Remote Control session. Before that version, Claude Code sent the Claude desktop app or IDE the `run /login` messages used when Remote Control can't refresh a login. From v2.1.238, both cases get lines that begin `Remote Control stopped — the app running this session`, which point at the app, the place where a hosted session's login token comes from.